Westlaw, Thomson Reuters' legal research product, gives answers a lawyer can rely on for reasons beyond the model on its own, according to CTO Joel Hron in a July 2026 Anthropic article. He credits decades of curated case law, the 2,700+ domain experts across the globe who annotate and enhance that content every day, and the evaluations Thomson Reuters builds on top of models like Claude. Hron added: "That human professional is still the one who is accountable for the end work product."